**Textbook passage: the division of labor between client and platform in Claude Managed Agents**

Consider an agent that answers a task by calling `POST /v1/messages` repeatedly. After each response, the developer's code runs whatever tools the model asked for, adds the results to the conversation history, and calls the endpoint again. Claude Managed Agents, a beta product enabled with the header `managed-agents-2026-04-01`, substitutes managed infrastructure for most of this hand-written code.

The first shift concerns what travels with each request. A Messages API loop supplies `model`, `messages` and `tools` every time it calls `client.messages.create()` in the Python SDK. Under Managed Agents, the model, the system prompt and the tools belong to an agent definition. A session, which is the stateful resource that carries out the work, keeps the history on the server, so the client stops resending it.

The second shift concerns where code runs. An agent receives the built-in toolset through one declaration:

```python
agent = client.beta.agents.create(
    name="Task Runner",
    model="claude-opus-5-6",
    tools=[{"type": "agent_toolset_20260401"}],
)
```

Those built-in tools execute automatically in the session sandbox. Bash commands, file operations and code execution all happen there, which removes the need to provision a separate sandbox for code the agent generates.

Two responsibilities remain with the developer. Custom tools are one. They are declared with JSON Schema, and the platform does not run them. The client does, each time an `agent.custom_tool_use` event arrives, and no longer as a step inside a request loop. Context is the other. A developer who wants the agent to know something can place it in the system prompt, provide it as file resources, or supply it through skills.